A backend developer at a small clinic-software company has to build a sandbox API that exchanges patient, visit and prescription records, and she wants complete JSON to copy from instead of guessing field shapes.

The `fhir-developer` skill in Anthropic's Claude for Healthcare plugin (GitHub repository anthropics/healthcare) covers FHIR API development and includes the file `references/resource-examples.md`. That file holds complete sample JSON for eight common FHIR R4 resources, meaning record types: Patient, Observation (vital signs), Encounter, Condition, MedicationRequest, Medication, OperationOutcome and CapabilityStatement. She installs the plugin with:

```
/plugin marketplace add anthropics/healthcare
/plugin install healthcare@healthcare
```

Her sandbox is the intended setting. The plugin is experimental, provided as-is for evaluation against test/sandbox systems, and not validated for clinical use.